**Q: I'm a WG Member of an MCP working group, and my day job is about to swallow me for a while. Will I lose my spot if I go quiet? Can I come back later?**

That depends on how long you are away. In Model Context Protocol (MCP) groups, a WG Member who does not participate for 3 consecutive months is moved to emeritus status. The move is reversible: you may return by demonstrating renewed participation.

There is also an upkeep duty attached to the tier. WG Members keep their name, organization and Discord handle current in the group's member list, so update your entry if you change employers or handles.